**Q: I've seen agent reviewers rubber-stamp each other's output. How is review structured in Anthropic's Claude Code Migration Kit?**

The kit's CLAUDE.md requires reviewers to be adversarial, separate and read-only. Each unit of work gets two reviewers in separate contexts. Both assume that the work is wrong, and both touch nothing. Every finding has to cite either a rule or a source line. When the two disagree, a third reviewer rules on the disagreement, with not-confirmed as the default. Changes are made by a different role, the fixers, who apply confirmed findings only.